The setup file for Amazon S3 storage in Enterprise Frontier Safeguards (beta, Claude Platform) names an Anthropic AWS account, and that account is your reference when reading AWS CloudTrail. Each `AssumeRole` call into the IAM roles that your setup created should come from it. Setup files from the Claude Console name account `804820989669`. Look in **Event history** in `us-east-2`, and contact your Anthropic account team if a different caller appears.